Claude 3D Builds, in beta on Pro, Max, and Ultra plans, offers two ways to start a design of a physical object. In a chat, ask Claude to use 3D Builds and describe the object: "Use 3D Builds to design a headphone hook that clips onto a 25 mm desk. I'll print it in PLA." On the web or in Claude Desktop, the sidebar works too: hover over Your library or Artifacts, click "+," and choose "3D Builds." That option may be listed under "More."